# How to call a paginated tool from a script on the Claude API (Python)

With direct tool calls, Claude asks for one page of a paginated tool, waits for your code to return it, then asks for the next. It also reads every row and does any arithmetic itself. Programmatic tool calling moves that work into a script that Claude writes and runs in a code execution container, so the model reads only what the script prints. In the November 2026 Claude Cookbook latency demo (Opus 5.5 at medium effort), adding up payouts through direct calls cost about 4,400 more output tokens than doing it from a script.

**1. Declare the tools.** Add the code execution tool, and name it in your custom tool's `allowed_callers`. Here `LIST_CLAIMS` is an ordinary tool definition with `name`, `description` and `input_schema`.

```python
SCRIPTS = "code_execution_20260120"
tools = [
    {"type": SCRIPTS, "name": "code_execution"},
    LIST_CLAIMS | {"allowed_callers": [SCRIPTS]},
]
```

**2. Run the loop.** Below, `send` is your own function that makes the request and returns the message, and `list_paid_claims` is your implementation of the tool.

```python
history, extra = [{"role": "user", "content": question}], {}
for _ in range(40):
    m = send(tools=tools, messages=history, **extra)
    history.append({"role": "assistant", "content": m.content})
    if m.container:
        extra["container"] = m.container.id
    results = [
        {"type": "tool_result", "tool_use_id": b.id, "content": list_paid_claims(**b.input)}
        for b in m.content
        if b.type == "tool_use"
    ]
    if results:
        history.append({"role": "user", "content": results})
    elif m.stop_reason != "pause_turn":
        break
```

**3. Answer the script's calls.** Your code still executes the tool. Calls made by the script arrive as `tool_use` blocks, the same as direct calls, and you reply with matching `tool_result` blocks. Put nothing else in that user message, because the results have to be all of it.

**4. Stop at the right time.** Every assistant reply goes into the history. A reply with tool calls gets results and another request. A reply without tool calls continues the loop only when `stop_reason` is `"pause_turn"`, and any other stop reason ends it.